**Review comments on a draft SSO plan for Claude and Claude Console**

The draft puts several organizations under one parent organization, the entity that stores shared single sign-on (SSO) settings for Claude and Console. Four statements need changes.

> "Both subsidiaries join our parent and keep their own Identity Providers."

A parent links to a single Identity Provider (IdP), and all organizations beneath it are managed through that IdP. The only exception is a parent enrolled in Centralized Management that has a Claude Enterprise organization or an eligible Claude Platform organization. State whether the exception applies, or plan for one IdP.

> "Finance will get one combined invoice after the merge."

Remove this line. Parent organizations cover domain verification, SSO configuration and user provisioning only. Each organization continues to handle its own billing, invoicing and usage tracking regardless of its parent.

> "The acquired company's organization has its own parent, so we'll ask support to detach it today."

Support is the right contact for detaching. However, detaching clears that organization's existing domain verification along with its SSO/SCIM configuration, SCIM being a user provisioning method. Add a step confirming that its admins know about this before the request goes out.

> "If the mergers fall through, the affiliate with only a Console account will set up SSO by itself."

A Console organization without a Team or Enterprise plan has to request a parent organization from Anthropic's Sales team. The Identity settings page shows up in Claude Console after that parent is created, and SSO setup can proceed from that point. Put the Sales request ahead of SSO setup in the schedule.